After two bike-rental companies merge, one engineer has to keep a damage-report summarizer running on Claude Opus 4.5. One side of the business buys from Microsoft and the other from Google and AWS, so she wants to know where the model can be reached at all.

Claude Opus 4.5 is offered on six platforms:

- Claude API
- Amazon Bedrock (bedrock-runtime)
- Claude Platform on AWS
- Claude Models on Google Cloud (Google managed)
- Claude Models on Google Cloud (Anthropic managed)
- Microsoft Foundry

All of the merged company's vendors are covered. AWS and Google Cloud each appear twice, and the two entries in each pair use different model IDs, so she has to note exactly which one an account uses.

Claude Opus 4.5 is deprecated, with retirement set for January 22, 2027. The recommended replacement is Claude Opus 5.6, which belongs in her consolidation plan.